**Q: Once I attach a Jira MCP server, do users have to say "use the Jira tool" before anything happens?**

They don't. With a Model Context Protocol (MCP) server attached through the beta MCP connector in the Messages API, a supported model such as `claude-opus-5-6` calls a tool when the user's request maps to that tool's described capability. The match can be explicit, as in "search Jira for open bugs". It can also be implicit: "what's blocking the release?" never names Jira, yet it leads to a tool call when a Jira server is attached. If you want the model to call MCP tools more or less readily, steer that through your system prompt.